**Test plan: a manual Claude tool-use loop with eager input streaming**

*Scope.* A Python loop that calls `client.messages.stream(...)`, reads `get_final_message()` and executes tools itself. Its `send_email` tool sets `eager_input_streaming: true`, so the Claude API streams the input without validating it first.

**Case A: the input parses but lacks a required field.**
A manual loop has no helper to validate for it, so it applies a pydantic model or explicit type checks. (The TypeScript counterpart is `schema.safeParse(block.input)`; a raw SSE or cURL client runs a strict `JSON.parse` on the joined fragments first.) Expected: the failure is treated exactly like invalid JSON, no email is sent, and Claude receives an error result so that it can retry:

```json
{
  "type": "tool_result",
  "tool_use_id": "toolu_01...",
  "is_error": true,
  "content": "{\"INVALID_JSON\": \"<the unparseable input you received>\"}"
}
```

**Case B: the bad input contains double quotes.**
Expected: `content` is itself valid JSON. This passes when a JSON library builds the wrapper, as in `json.dumps({"INVALID_JSON": raw})`, and fails with string concatenation.

**Case C: the input cannot be parsed at all.**
The Python SDK raises `ValueError` from the stream iterator. Expected: a handler around the whole `with client.messages.stream(...)` block catches it. A variant built on a tool runner (beta) needs the handler around the runner loop, which surfaces the same error.

*Interpreting results.* Broken parameters in these cases do not indicate a defect in eager mode. With default buffering, the server would have passed along the identical broken parameter as a single string value; eager mode shifts the handling to the client.